A business school student writing about healthcare services asks what adopting AI did to one company's staff roles and customer base. Anthropic's case study says that selecting Claude as the core LLM fundamentally changed Carta Healthcare's business model. Claude and Lighthouse, Carta's platform for clinical registry abstraction, automate the cognitive work of abstracting unstructured clinical data. Andrew Crowder, Carta's Vice President of Engineering and CISO, said this transformed the company's clinicians "from manual data hunters into high-value validators." On the customer side, the figures are Carta Healthcare's own: it reports 100% customer retention, and 90% of customers also expand their engagement over time.